**Q: I've run email campaigns for years with a single button per message. Is that also what Anthropic's marketing plugin recommends?**

Yes. The plugin's `content-creation` skill says each email should have one primary call to action (CTA), made visually distinct. It also recommends subject lines that create urgency or curiosity or state clear value, and personalization by name, company or behavior where possible.

Body copy should stay scannable through bold key phrases, short paragraphs and bullet points. The skill says to test everything, naming subject lines, send times, CTA copy and layout. It advises a mobile-first approach on the grounds that most email is read on mobile.